**`Remove-Item` check order in Claude Code**

`Remove-Item`, run through Claude Code's PowerShell tool, is evaluated by its target against three cases, and the first one that matches decides the outcome:

1. **System paths** (filesystem root, drive roots, their top-level directories, your home directory): denied in every permission mode without asking.
2. **Wildcards** (a bare `*`, or a target ending in `/*` or `\*`): denied in every permission mode without asking.
3. **Your working directory or one of its parents, with `-Recurse`**: handled as a command needing approval under the current permission mode, except that `bypassPermissions` mode skips this check.